The project plan for a beekeeping association's newsletter helper lists a week of work: receive each search that Claude asks for, run it, feed the findings back, and repeat.

With the Claude API's web search tool, that loop already exists. Web search is a server tool, meaning Anthropic runs it. The API executes the tool calls itself in a server-side agentic loop, and the response shows each call as a `server_tool_use` block along with its result. The helper's code does not perform the search and sends no `tool_result` for it.

One task stays on the plan. On a long-running turn the API might pause the loop and return `stop_reason: "pause_turn"`. The helper should check for that value and, when it appears, send the paused response back unchanged in another request with the same tools so that Claude can continue its turn.